Padding the report of an uneventful week costs trust in the reports of busy weeks, so a quiet shift should be summed up in two lines with nothing added. At the other end, an incident that recurred when it could have been prevented should be stated bluntly, as in "2 auto-reverts, both preventable." Both instructions are given to Claude for the weekly on-call handoff by the `handoff` skill in Anthropic's On-Call Kit (anthropics/oncall-kit).